**I already set up another claude-for-legal plugin. Will the litigation one make me type in my company details all over again?**

It shouldn't. The `/cold-start-interview` skill in the litigation-legal plugin, part of Anthropic's claude-for-legal GitHub repository, first looks for a shared company profile at this path:

```
~/.claude/plugins/config/claude-for-legal/company-profile.md
```

If that file exists, the skill tells Claude to read it and show a one-line confirmation: "You're [name], [practice setting], at [company], [industry], operating in [jurisdictions]. Right? (Or say 'update' to change the shared profile.)" Once you confirm, the company questions are skipped and the interview goes straight to the questions specific to the litigation plugin.